**Memo to the budget owner: why our Claude API savings plan leads with percentages**

You asked why the plan says "about 20% of the current bill" for one item when you expected a dollar amount. The unit reflects the data we hold.

Before changing any code, we sized every cost lever that our token profile showed to be applicable. A lever is one way to reduce spend, such as prompt caching or batch processing, and its size is a ceiling, the most it could save. Sizing first lets us put the shortlist in order. We also follow a presentation rule: an estimate must never look like a measurement.

Three levels of evidence exist, and each has its own unit.

1. With usage and cost reports, a ceiling is a dollar range carrying the label `measured`.
2. With the application's own `usage` logs, or only a bill total that someone reports to us, it is a percentage of the current bill.
3. With none of these, the analysis rests on reading the code, and a ceiling is a relative bucket ("largest / medium / small") or an order-of-magnitude band without specific figures.

We are at the second level. Our service logs `response.usage` for each request, which is enough to support percentages. Had we lacked those logs, the reports and your bill total, you would be reading only words like "largest" and "small."

Dollars still appear, but only in parentheses, as in "20% (~ $1,200 at your reported $6,000/mo)". The claim we are making is the 20%. The $1,200 is multiplication on the monthly total you supplied, so it is your arithmetic and not a measurement of ours.